**Giving a Claude managed agent Anthropic or custom skills**

An agent in Claude Managed Agents can be given skills that Anthropic manages as well as skills that a user created. For the former, the entry's type is `anthropic` and its `skill_id`, such as `xlsx`, is 1 to 64 characters; the latest version is used unless `version` pins one. For the latter, the type is `custom` and `skill_id` identifies the user's skill. Both kinds of entry go in the optional `skills` array of the beta Create Agent request (`POST /v1/agents`, `anthropic-beta: managed-agents-2026-04-01`).

```json
{
  "model": "claude-opus-5-5",
  "name": "spreadsheet-helper",
  "skills": [{"type": "anthropic", "skill_id": "xlsx"}]
}
```